**Automated results and manual testing in TestDino: a comparison**

TestDino Plugins is aimed at teams running Playwright or other automated suites who want CI results, flaky-test history and manual test assets within reach of AI agents such as Claude Code, Cursor and Codex, all without leaving the editor. The TestDino MCP server, which connects those agents to the data, handles both test results and manual testing work.

| | Test runs and test cases | Manual testing work |
| --- | --- | --- |
| Objects | Runs, failures, test cases | Manual test cases, suites, runs, releases or milestones, exploratory sessions |
| Actions | List, review, inspect | Create, update, track; releases can also be listed and inspected |

On the results side, a user lists runs and reviews failures by branch, commit, author, environment or time range. For a single test case, the user can inspect details, historical failures, retries and artifacts. Prompts such as `Show test runs from the last hour` and `Find flaky tests in TestDino from the last 3 days` belong here.

On the manual side, the agent can change records. It creates and updates manual test cases, suites and runs, including per-case results. It lists, inspects, creates and updates releases or milestones, and it creates and tracks exploratory testing sessions. TestDino's example prompts include these:

```text
Create a manual test case in TestDino for checkout
List releases in TestDino for project xyz
Mark TC-156 as passed in RUN-12
Assign TC-156 in RUN-12 to alice@example.com
```

The server can also validate access and discover a user's organizations and projects.